To learn how much of a user's cost went to tokens, web search or code execution, a Claude Enterprise organization groups the legacy `GET /v1/organizations/analytics/user_cost_report` by `cost_type`. To see token cost divided by token type, with every row marked `cost_type: "tokens"`, it groups by `token_type`. A view that has the token-type detail and also the web-search and code-execution rows comes from sending `group_by[]=cost_type` and `group_by[]=token_type` in the same request. These extra rows can push a page past `limit`.